Key spelling matters when sending an undocumented field to the Claude API from PHP: use the API's form, like `max_tokens`, rather than the SDK's named argument `maxTokens`. The Anthropic PHP SDK allows such extras on any endpoint and also lets you read undocumented response properties. Pick the option by where the value travels. Query values go in `extraQueryParams`, body values in `extraBodyParams` and headers in `extraHeaders`, all associative arrays given to `RequestOptions::with()`.

```php
use Anthropic\RequestOptions;

$message = $client->messages->create(
    maxTokens: 1024,
    messages: [['role' => 'user', 'content' => 'Hello, Claude']],
    model: 'claude-opus-5-6',
    requestOptions: RequestOptions::with(extraBodyParams: ['my_body_parameter' => 'value']),
);
```